To run Claude Code's primary model on Sonnet rather than the more expensive Opus on Amazon Bedrock, pick one of two methods. On the Invoke API, and only when allowlist enforcement for the Default model is turned off, you can define `ANTHROPIC_DEFAULT_SONNET_MODEL` and keep `ANTHROPIC_DEFAULT_OPUS_MODEL` undefined. Alternatively, put a complete Sonnet model ID, such as `us.anthropic.claude-sonnet-4-6`, in `ANTHROPIC_MODEL`.